When review season comes, a reviewer may want an ongoing record of observations about colleagues that nobody else can read. Windmill supports this with notes that are kept over time and are visible to their author alone. The feature is called private notes, and it is available in Claude through the Windmill HR connector from the Claude marketplace.